Claude connectors, which give Claude access to outside apps on a user's behalf, are suggested by Claude as the user works. Anthropic's April 23, 2026 announcement said a suggested connector can be installed with a click on desktop or a few taps on mobile. Once connected, the service is available in every conversation.